The DNS, TCP and TLS checks are part of `doctor`, the diagnostic command of the Claude Enterprise MCP tunnel client. A DNS or TCP failure calls for comparing your firewall rules with the outbound connections of the tunnel stack. A TLS failure has two branches. If a forward proxy intercepts TLS, use the fix for the error `certificate signed by unknown authority`. If nothing intercepts TLS, check the firewall.